Extended-thinking traffic, requests with `thinking.type: "enabled"` on Claude 4.6 and earlier models or Claude Mythos Preview, has no guaranteed outcome from a Claude API prompt cache pre-warm. The `max_tokens: 0` request that writes the cache must omit the setting, so it differs from the real calls. Whether its entry is still useful depends on where the model renders the thinking configuration in the prompt, and that position is not documented per model. The pre-warm may help or it may not.